**Comparison: the two declarations in a DMCA takedown notice**

The takedown skill in the ip-legal plugin (anthropics/claude-for-legal) lists six elements that 17 U.S.C. §512(c)(3)(A) requires, and treats all six as mandatory. Four of them supply particulars: a signature, physical or electronic, from the rights holder or authorized agent; the copyrighted work, given by title, description and any registration number; the infringing material and where to find it; and an address, phone number and email for the complaining party or agent. The remaining two are first-person declarations, and they differ in subject and form.

**Element 5: good-faith belief**

This declaration concerns whether the use is permitted. The skill's wording, adapted from the statute, reads:

> I have a good faith belief that use of the copyrighted material described above is not authorized by the copyright owner, its agent, or the law.

**Element 6: accuracy and authority**

This one concerns the notice's contents and the sender's standing to send it, and it carries the oath. It answers §512(c)(3)(A)(vi), which calls for "a statement that the information in the notification is accurate, and under penalty of perjury, that the complaining party is authorized to act on behalf of the owner of an exclusive right that is allegedly infringed." The skill adapts that text as:

> I swear, under penalty of perjury, that the information in this notification is accurate and that I am the copyright owner, or am authorized to act on behalf of the owner, of an exclusive right that is allegedly infringed.

Of the two, only the sixth element contains the words "under penalty of perjury".